# Design note: adopting Claude Sonnet 5.5 in a multi-model, multi-account service

**Context.** The service replays signed `thinking` blocks through the Claude API, routes conversations between models, and sends traffic from more than one account. Three properties of Claude Sonnet 5.5 shape the design.

**Which conversations may arrive.** Claude Sonnet 5.5 reads thinking written by Claude Sonnet 5, Claude Opus 4.8, Claude Haiku 4.5 and earlier models, as well as Claude Haiku 5.5, on every platform that offers both models. It cannot read Claude Opus 5, Claude Opus 5.5, or any Claude Fable or Claude Mythos model. Conversations arriving from those models lose the blocks for that request as `model_binding_mismatch` drops, so the router sends them to Claude Sonnet 5.5 only when the turn can do without that reasoning.

**Account pinning.** A block from Claude Sonnet 5.5 belongs with the account that produced it or a linked account. If a different account sends it, the request succeeds but the model never sees the block. Earlier models' blocks travel unaffected. The setting for edited histories, `prefix_mismatch_behavior`, has no influence, because account routing is not an edit. Each conversation is therefore pinned to its account. The service sends the preserved-thinking beta header, since the drop is otherwise silent. On the Claude API and Google Cloud Vertex AI it then appears as:

```
{"type": "thinking_dropped", "reason": "organization_binding_mismatch", "path": ...}
```

**History policy under `"between_tools"`.** This thinking type stands where `"disabled"` did. Sending it together with `block_binding` returns a 400, which rules out `drop_block`. Histories in this mode are append-only; where an edit is unavoidable, thinking blocks are stripped from the edited turn onward. Monitoring watches for `thinking_mismatch_allowed`, which the beta header alone reports, on requests with no error, for blocks whose preceding conversation changed.